Tomasz is a developer building an internal dashboard for his IT department. He wants each row to show one access role next to what that role permits for a given integration, and while reading the Claude API's beta organization connectors reference he needs to know which object holds that pairing.

The object is `BetaConnectorRBACRole`. It represents one of the organization's RBAC Roles paired with what that role grants for the connector. Both halves of his row, the role and its grant, are covered by the one object, so it suits the layout he has in mind.

The object is documented with the beta endpoint List Connector RBAC Roles, which lists what each of the organization's RBAC Roles grants for one Connector:

```
GET /v1/organizations/connectors/{connector_id}/rbac_roles
```

Tomasz supplies the `connector_id` of the connector his dashboard is displaying.